**Lab notebook: trying a beta feature in a Ruby Message Batch**

*Goal.* Run our product-tagging prompts as a Message Batch, the Claude API's way of submitting many requests together, using the Claude Ruby SDK and a beta feature.

*Morning.* The tagging request uses `TagLookup`, a class of ours derived from `BaseTool`. It can't go into the batch as it stands, because a batch's `params` take no `BaseTool` class, and the same applies to `BaseModel`. I rewrote the tool as a hash. The schema didn't need retyping, since such a class supplies it:

```ruby
TagLookup.to_json_schema
```

*Late morning.* I submitted the batch and only then noticed that I had used `client.messages.batches`, the ordinary namespace, and had named no beta. Beta features belong to `client.beta.messages.batches`. The batch I had just created was therefore not the experiment I wanted.

*Noon.* I hadn't saved the ID of the unwanted batch, so I went through the existing ones. Calling `auto_paging_each` on the result of `list` iterates over them:

```ruby
client.messages.batches.list.auto_paging_each { |batch| p batch }
```

Once I had copied the right ID into `unwanted_id`, a single call canceled that batch:

```ruby
client.messages.batches.cancel(unwanted_id)
```

*Afternoon.* I resubmitted through the beta namespace. The `betas:` argument goes beside `requests:` at the top of the call. In the snippet, `beta_names` holds the betas being tried and `requests` is the array of request hashes built in the morning:

```ruby
batch = client.beta.messages.batches.create(
  betas: beta_names,
  requests: requests
)
puts "Created #{batch.id}"
```

This time the ID went into a file straight away. The batch may take up to 24 hours, so reading the results is tomorrow's entry.